**Keeping the key pressed while I dictate long prompts in Claude Code is tiring. Is there a toggle style?**

There is. The `mode` field in Claude Code's `voice` setting takes one of two values. With `"hold"`, you keep the dictation key down while you speak and let go to stop. With `"tap"`, one tap starts the recording and a second tap sends it. Hold is what Claude Code uses when `enabled` is `true` and no `mode` is given, which may be why you're seeing it. To switch, put this in any settings file:

```json
{
  "voice": {
    "enabled": true,
    "mode": "tap"
  }
}
```

Voice dictation requires a claude.ai account in both modes.